**Q: I have a federation rule set up, and now I want to see which workspaces go with it, attach another one and take an old one off. I assumed `client.organization().workspaces()` in the Anthropic Rust SDK handles that. Does it?**

No. A federation rule's workspaces have their own resource in the Anthropic Rust SDK, nested under the rule: `client.organization().federation().rules().workspaces()`.

To see them, await `list(WorkspaceListParams)`, which sends `GET /v1/organizations/federation_rules/{federation_rule_id}/workspaces` and returns `Page<FederationRuleWorkspace>`. To attach one, await `add(WorkspaceAddParams)`, which sends `POST` to that same path and returns a `FederationRuleWorkspace`. To take one off, await `remove(WorkspaceRemoveParams)`, which sends `DELETE /v1/organizations/federation_rules/{federation_rule_id}/workspaces/{workspace_id}` and returns `WorkspaceRemoveResponse`. Only the removal path carries a `workspace_id`.